**Q: I thought memory history expired at 30 days, but I'm seeing versions older than that on a memory we rarely touch. Is that a bug?**

That's expected. Claude Managed Agents memory stores (beta) record every change to a memory as a memory version, and two retention rules apply. First, each version is kept for 30 days from when it was written. Second, the recent versions of a live memory, one that still exists in the store, are always kept regardless of age. A memory that seldom changes can therefore show history going back further than 30 days, because its recent versions are old ones. The exception is stated for live memories only, so don't count on it after a memory is deleted.